`sandbox.network.deniedDomains` in the Enterprise Admin Console's JSON blocks a host that a computer's Claude Code managed settings would otherwise open to sandboxed commands. It's needed because, while a developer is signed in, **Allowed egress hosts** isn't the only source of reachable hosts. Sandboxed commands can also connect to the hosts in the computer's `sandbox.network.allowedDomains` and in its `WebFetch(domain:…)` allow rules.